Without extra configuration, the Claude Code sandbox shields just a default list of common credential locations from sandboxed commands, a list governed by the `preset` key. Protecting any further file or environment variable means declaring an entry for it, made of a `mode` together with either a `path` (for a file) or a `name` (for a variable). Those declarations live in the `sandbox.credentials` object, whose six keys are `files`, `envVars`, `preset`, `allowPlaintextInject`, `awsPairs`, and `sigv4`.